**cache read price per Claude model? need actual numbers**

As multiples of each model's input price:

| Model | Prompt cache read |
| --- | --- |
| Claude Haiku 5.5 | 0.1x |
| Claude Opus 5.5 | 0.05x |
| Claude Sonnet 5.5 | 0.05x |
| Claude Fable 5.1 | 0.025x |
| Claude Fable 5.2 | 0.025x |

No single rate covers all models, but a read never costs more than a tenth of the input price. The rate matters when you choose a cache duration. A keep-alive request, which re-sends a prompt so the 5-minute cache doesn't expire, costs little more than one cache read. On Opus 5.5, Sonnet 5.5, Fable 5.1 and Fable 5.2, keeping the 5-minute cache warm can come out cheaper than the 1-hour duration, depending on your pause pattern.